The user chooses the folders and tools within Claude's reach, and everything else stays untouchable to it. That is how Miro's Betty Woods described permissions in Claude Cowork, and reading up on that structure ended her early worries. Until then, the prospect of an accidental deletion or an unintended email had kept the Scaled Success Lead for Global Programs from connecting Gmail or Google Drive, which postponed some workflows. Her advice in Anthropic's Q&A was, "don't let a lack of control paralyze you."